**Q: I know Zoom's Client View gives you the standard Zoom interface, but can I hide pieces like the header or the invite button?**

Several elements can be toggled. In the Zoom Meeting SDK Web Client View, four `ZoomMtg` methods accept `{ show: true }` to show an element or `{ show: false }` to hide it. `showMeetingHeader` controls the meeting header, `showInviteFunction` the invite button, `showJoinAudioFunction` the join audio button, and `showCalloutFunction` the callout button. The Zoom plugin for Claude also documents `ZoomMtg.reRender`, which re-renders the UI with new options, such as a `lang` of `'de-DE'`.

```javascript
ZoomMtg.showMeetingHeader({ show: false });
ZoomMtg.showInviteFunction({ show: false });
ZoomMtg.showJoinAudioFunction({ show: true });
ZoomMtg.showCalloutFunction({ show: true });
ZoomMtg.reRender({ lang: 'de-DE' });
```